**Who pays when someone DMs Claude directly in Slack?**

*New admin here. I understand channel work with Claude Tag comes out of our organization's balance. Do private one-on-one messages work that way too?*

One-to-one DMs are handled separately, and the answer depends on the sender. If the member has connected a Claude account, the DM bills to that person's own seat. It follows the seat's usual limits, and neither the organization's usage balance nor the Claude Tag spend limit is involved.

If the member hasn't connected a Claude account, the DM can bill to the organization's usage balance, capped by the limits for each member.

Group DMs are a different case: work in them bills to the organization's usage balance, as channel work does.